**Q: Round a date down to its month. Same syntax everywhere?**

The syntax varies. The data-context-extractor skill in Anthropic's knowledge-work-plugins repository lists month truncation per dialect in its SQL dialect reference:

```
BigQuery               DATE_TRUNC(date_col, MONTH)
Snowflake              DATE_TRUNC('MONTH', date_col)
Databricks/Spark SQL   DATE_TRUNC('MONTH', date_col)
PostgreSQL/Redshift    DATE_TRUNC('month', date_col)
MySQL                  DATE_FORMAT(date_col, '%Y-%m-01')
```

BigQuery stands apart because it puts the column first and writes `MONTH` without quotes. Snowflake, Databricks and PostgreSQL/Redshift put the unit first as a quoted string, shown in uppercase for Snowflake and Databricks and in lowercase for PostgreSQL/Redshift. For MySQL, the reference uses `DATE_FORMAT` with the format `'%Y-%m-01'` for truncation.